Follow one request from a shipped iOS 27 (beta) app that holds no Claude credential. It leaves the device as a standard Messages API request and goes to the developer's server rather than to Anthropic. There it gains a Developer API key or a Workload Identity Federation access token, sent as `Authorization: Bearer <credential>`, and continues to `https://api.anthropic.com`. In the beta Claude for Foundation Models Swift package, this production route is selected by setting `baseURL` to the server's address and `auth:` to `.proxied`.